The runbook for a newspaper's fact-checking assistant has two empty headings, "first-time provisioning" and "routine certificate refresh". The new on-call engineer needs to know which command belongs under each for the tunnel that fronts the archive's MCP server.

MCP tunnels on Claude Platform, currently in research preview, include a setup component with two documented subcommands that match those headings.

`setup init` goes under the first. It attaches to an existing tunnel, or creates one when no tunnel ID is supplied. It then generates a certificate authority (CA) and a server certificate, registers the CA, retrieves the tunnel token and writes the results out.

`setup renew-cert` goes under the second. Its job is narrower: it issues a new server certificate signed by the stored CA, without any API calls.

On Docker Compose, either one runs as `docker compose run --rm setup <subcommand>`.